**Putting closely collaborating agents side by side**

A simulation in which several Claude Agent SDK agents interact in a shared environment calls for their subprocesses to run together in a single container. Sharing a container brings two risks: one agent can overwrite another's files, and a `CLAUDE.md` memory file meant for one agent can leak to the others. Separate working directories, set through the `cwd` option of each `query()` call, address the first risk, and isolated settings loading addresses the second. This setup for close collaboration is the multi-agent container pattern.